# Naming rules for Claude Code plugins and marketplaces

Claude Code identifies a plugin as `plugin@marketplace`, where the marketplace is the catalog the plugin is installed from. Several rules apply to those two names, and `claude plugin validate` checks them. Some come from Claude Code itself and some from other Claude products.

**The plugin id rule.** Each half of the id may contain only a-z, A-Z, digits, `.`, `_` and `-`, and its first character must be a letter or digit. A marketplace `name` that breaks this produces an error beginning `Claude Code cannot install plugins from marketplace "<name>"`, and an entry `name` that breaks it produces `Claude Code cannot install plugin "<name>"`.

**Hidden characters.** A control or bidirectional-formatting character, such as an escape or a newline, is an error in either name: `Marketplace name cannot contain control or bidirectional-formatting characters`, with a matching `Plugin name` message. Before v2.1.247, a marketplace name with such a character was reported only as `Marketplace name impersonates an official Anthropic/Claude marketplace`.

**The claude.ai marketplace sync.** This sync requires kebab-case plugin names: lowercase letters, digits, and hyphens. A name like `My_Plugin` satisfies the id rule and still draws the warning `Plugin name "<name>" is not kebab-case`.

**Claude Desktop.** Two warnings concern Desktop. Its managed marketplace sync rejects `org`, `org-provisioned`, and `unknown` as marketplace names, whatever their casing, which the validator reports as `Marketplace name "<name>" is reserved in Claude Desktop`. Desktop also limits marketplace and plugin names to 128 characters drawn from letters, digits, `.`, `_`, and `-`, beginning with a letter or digit. A name outside those limits gets a warning that it `is not accepted by Claude Desktop`.